# Troubleshooting: the wrong version is marked "latest" in the MCP Registry

**Applies to:** Model Context Protocol (MCP) servers published to the MCP Registry, which is in preview.

**Background.** Each time a server is published, the registry attempts to parse the `version` in `server.json` as a semantic version. A string that parses is sorted and receives the "latest" mark only when appropriate. A string that fails to parse receives the mark every time. The two symptoms below follow from these rules.

**Symptom 1: a new version took "latest" although it should rank lower.**
Check whether the new string is a valid semantic version. When a server has been using semantic versions and then publishes one that does not conform, the nonconforming version becomes "latest" even if it would otherwise sort before the existing ones. Date-style versions can cause this. `2025.11.25` and `2025.6.18` are semantic dates and are recommended. `2025.06.18` and `2025-06-18` are non-semantic dates and are merely allowed. The lookalikes `2025.6.18` and `2025.06.18` both come with a caution, so compare the published string character by character.

**Symptom 2: a metadata update was published but did not become "latest".**
Check whether a prerelease followed its regular version. Prerelease server versions such as `1.2.3-1` are the advised way to publish several times while the package or remote URL stays the same, for example with the package `version` remaining at `1.2.3`. Semantic versioning places `1.2.3-1` ahead of `1.2.3` in the order, meaning it counts as earlier. If `1.2.3` is already in the registry, a later `1.2.3-1` is not marked "latest". Publishers who expect such updates should use the prerelease form before the regular version goes out.